An older Claude API integration may reserve a set number of tokens for Claude to reason with before it answers. That design is tied to earlier Claude models and has been deprecated. Adaptive thinking works another way, with Claude determining how much reasoning each request needs and effort tuning how readily and deeply it thinks. The fixed-budget mode found in such an integration is called extended thinking.